# Code review checklist for a beta Bedrock API session client

A client that sends and reads session events in the beta Bedrock API should pass these checks.

**It treats Send Events as a call that may start a sandbox.** `POST /anthropic/v1/sessions/{session_id}/events` sends events to a session, and it also tries to start the session's sandbox when none is running.

**It knows the interrupt exception.** A Send Events request that holds only `user.interrupt` events does not try to start the sandbox. The exception requires every event in the request to be of that type, so a request that mixes `user.interrupt` with other events still makes the attempt.

**It is prepared to wait and to fail when S3 is not involved.** In a session with no S3 resource (meaning no `s3_mount` or `s3_object` resource) and no S3 skills folder, Send Events can wait for the sandbox and fail if the sandbox does not start. The same is true of a Create Session request, `POST /anthropic/v1/sessions`, that includes `initial_events`. The reviewer should confirm that both calls have a failure path.

**It accepts two event types for built-in tool results.** Such a result can arrive as `user.tool_result` or as `agent.tool_result`, and the client should handle both. The check applies wherever events are read: listing a session's events, streaming them, listing a session thread's events and streaming those.